**sql-queries: BigQuery arrays and structs**

The BigQuery reference in the sql-queries skill, from Anthropic's Data Analyst plugin in anthropics/knowledge-work-plugins, lists four array operations and one form of struct access, which uses a dot between column and field. It also notes that `SPLIT` returns an ARRAY, while `ARRAY_TO_STRING` joins an array into a string.

```sql
-- Array operations
ARRAY_AGG(column)
UNNEST(array_column)
ARRAY_LENGTH(array_column)
value IN UNNEST(array_column)

-- Struct access
struct_column.field_name

-- String manipulation
SPLIT(str, delimiter)  -- returns ARRAY
ARRAY_TO_STRING(array, delimiter)
```